A chief operating officer at a logistics company has to contribute to the document that buyers will read during the company's sale. He has one list describing how the business runs today and another of ideas for making it bigger, and he wants to know how they will be used.

In the structure that the cim-builder skill sets for a Confidential Information Memorandum (CIM), these feed two sections of 2-3 pages each. The skill is part of the Investment Banking plugin in Anthropic's anthropics/financial-services repository.

Growth Opportunities takes organic growth levers (new products, markets, pricing), M&A or add-on opportunities, operational improvements, technology investments and white space analysis. Operations takes organizational structure, key personnel, facilities and geographic footprint, technology and systems, and supply chain and vendor relationships.

His planned process improvements belong under Growth Opportunities, and his current depots and suppliers belong under Operations.